# Design note: automatic backgrounding of MCP tool calls in Claude Code

**Behavior.** A long call to a Model Context Protocol (MCP) tool doesn't have to hold up the conversation. Once a call in the main conversation passes two minutes, Claude Code turns it into a background task. Claude continues working and receives the result when the call finishes. Code Mode uses a longer wait: a call made from code has up to ten minutes before it is backgrounded, which lets the code get the result.

**Lifecycle.** `/tasks` lets you follow or stop the task. Stopping it means Claude never gets the result, although the server may complete the work anyway. Exiting the session ends the task. This differs from an MCP task, a long job that the server runs itself, which keeps running on a remote server.

**Calls that stay in the foreground.**

- Subagent calls, with the exception of an MCP task in the cloud
- Calls to IDE servers
- Calls in non-interactive mode, unless `CLAUDE_AUTO_BACKGROUND_TASKS` is set to `1`
- Calls showing an elicitation dialog (a request for your input), until you close the dialog

**Controls.**

| Goal | Setting |
|---|---|
| Move the threshold | `CLAUDE_CODE_MCP_AUTO_BACKGROUND_MS` in milliseconds |
| Disable MCP call backgrounding | `CLAUDE_CODE_MCP_AUTO_BACKGROUND_MS=0` |
| Disable it together with background commands | `CLAUDE_CODE_DISABLE_BACKGROUND_TASKS=1` |

Lowering the threshold doesn't shorten the Code Mode wait, so calls from code still get up to ten minutes.